**Q: Scopes for managing Zoom CRC API Connectors?**

The Zoom plugin's granular scopes reference, in Anthropic's knowledge-work-plugins repository, lists five operations on an API Connector in Zoom's Conference Room Connector (CRC) API. Here are the `:admin` forms:

```
crc:read:apiconnector:admin
crc:read:list_apiconnectors:admin
crc:write:apiconnector:admin
crc:update:apiconnector:admin
crc:delete:apiconnector:admin
```

In order, these go with the endpoints that get one connector, list connectors, create a connector, update a connector and delete a connector. Each also exists with `:master` in place of `:admin`. Listing uses a different resource name, `list_apiconnectors`, while the other four use the singular `apiconnector`.